Priya maintains a support tool in which an agent and a customer share a browser view. Customers on shaky Wi-Fi sometimes drop for a few seconds, and others reload the page partway through. She wants to know whether she should plan for these cases.

The partner-built Zoom plugin in Anthropic's knowledge-work-plugins GitHub repository addresses this. It is a Claude plugin for planning, building and debugging Zoom integrations, and its `cobrowse-sdk` skill includes an example page titled Auto-Reconnection, at `partner-built/zoom-plugin/skills/cobrowse-sdk/examples/auto-reconnection.md`.

Its instruction reads: "Implement reconnection handlers for transient network interruptions and refresh scenarios." A reconnection handler is code that re-establishes a lost connection. Priya's two cases match the two that the page names, so she should handle both brief network drops and refreshes. The page is short and points to Get Started and Features (official) for more.